**I'm curious how an abstract idea turns into code. Say the philosophy is about things growing naturally, or about elegant math. What techniques does the algorithmic-art skill suggest?**

Anthropic's algorithmic-art skill in anthropics/skills offers three suggestions for each theme, to be considered when Claude expresses its written algorithmic philosophy as p5.js code.

For a philosophy about organic emergence, it suggests:
- elements that accumulate or grow over time
- random processes constrained by natural rules
- feedback loops and interactions

For a philosophy about mathematical beauty, it suggests:
- geometric relationships and ratios
- trigonometric functions and harmonics
- precise calculations creating unexpected patterns

The skill introduces both lists with the words "consider using," and it says the philosophy should dictate what to build.